A ticket-routing service for an IT help desk ends every request with an `assistant` message that begins Claude's answer. After the team switches to `claude-opus-5-6`, those requests come back as 400 errors, and one engineer suggests pinning an older API version.

Pinning would change nothing. That final `assistant` message is a prefill, and the Claude Messages API accepts or rejects a prefill according to the model, regardless of API version. Claude 4.5 and earlier models take one as long as the model isn't retired on the platform in use, since every request to a retired model fails. Every other model, `claude-opus-5-6` included, answers a prefill with a 400 error.

The team should end `messages` with a `user` message and use an alternative, such as structured outputs for schema-following JSON or a format description in the system prompt.